Compaction's summarization call on the Claude API carries a charge: it is billed like any other request and appears under `usage.iterations`. Compaction itself is the server-side edit that summarizes a conversation and continues. It exists in two forms, token-threshold and on-demand. On platforms that offer the on-demand form, Anthropic's docs prefer it, and the Compaction documentation gives its status and platform availability.